The CTO of a furniture-visualization app plans to give an intern read-only access to the security review screen in claude.ai. He assumes a limited role will show only a trimmed view, without the notes senior staff wrote last year.

Role does not filter comments on the Security posture page. A member with **Can view** or **Can manage**, the two settings in a custom role's **Security posture** row, sees every comment that the page displays to an Owner. That covers:

- comments other members saved
- any comment saved before the member got access
- "reasons", the page's name for comments on an accepted risk for an automatic control or an information-only control

Assigning either setting gives the intern access to all of these, so the CTO should make his decision with that full set in mind.